Where the work happens points to the tool. If an agent has to operate a computer, Claude Opus 4.8 offers computer use in two forms on Claude Platform: the toolset `computer_toolset_20260801` and the tool version `computer_20251124`. If the job takes place inside webpages, the same model additionally supports the browser use tool, whose identifier is `browser_toolset_20260801`.